To keep privilege from being waived by accident, privilege markers go on conservatively. To show a reviewing lawyer which citations came from a research tool and which still need checking, each one carries a tag for where it came from. Filing, sending and executing count as consequential actions and wait for explicit confirmation. Anthropic's README describes these protections for the Privacy Counsel Plugin, `privacy-legal`, in Claude for Legal.